Each morning Rafael, a freelance mobile developer, opens his laptop to review what an agent did across several sessions. He wants the work saved in version history as each session ends, without having to remember to ask for it.

The Claude Code config in Anthropic's repository anthropics/cwc-long-running-agents includes a hook that handles this. The script `.claude/hooks/commit-on-stop.sh` makes a commit at the end of every session.

Rafael gets it by copying the config's `.claude/` folder into his project and making the hook scripts executable:

```bash
cp -r .claude/ /path/to/your/project/
chmod +x /path/to/your/project/.claude/hooks/*.sh
```

His machine needs `bash`, `git` and `python3`, which the config's hooks require. The hook is an example implementation, so he can adapt it to fit his project.